**Q: I already hold a federated Claude API token for one workspace. Can I just change `ANTHROPIC_WORKSPACE_ID` and keep using that token against another workspace?**

No. With Workload Identity Federation (WIF), the workspace is fixed at the moment of the token exchange, when your identity provider's JWT is traded for an Anthropic access token at `POST /v1/oauth/token`. The minted token is scoped to the workspace that `ANTHROPIC_WORKSPACE_ID` names at that point, and editing the variable afterward doesn't rescope a token you already have.

Switching workspaces takes a new exchange. Set `ANTHROPIC_WORKSPACE_ID` to the `wrkspc_...` ID of the other workspace and have the Anthropic SDK perform a fresh exchange, which yields a token scoped to that workspace.